# Glossary for CMEK setup on Claude Platform on AWS

**CMEK.** Short for customer-managed encryption keys. On Claude Platform on AWS, you create an AWS KMS key in your own AWS account and attach it to a workspace.

**Account managed by AWS.** A label in the Claude Console sidebar that tells you which of two AWS setup procedures applies. When it is present, follow the Claude Platform on AWS procedure. When it is absent, follow "Set up CMEK with AWS KMS".

**Service principal.** The AWS identity that the key policy lets use your key. Its name is `aws-external-anthropic.amazonaws.com`, and a policy statement names it like this:

```json
"Principal": {
  "Service": "aws-external-anthropic.amazonaws.com"
}
```

Take the name only from Anthropic's published documentation, and never use one that someone sends by email or chat.

**Compartment ID.** The workspace value that replaces `<COMPARTMENT_UUID>` in Anthropic's sample key policy. The Get Workspace endpoint returns it as `compartment_id`. In the Claude Console, open the Data retention page, choose the workspace in the dropdown at the top, and copy the value under **Encryption key**.

**Workspace ID.** A different identifier, beginning with `wrkspc_`. It is the last part of a workspace ARN, and the compartment ID is not a substitute for it there.

**Full workspace ARN.** A string of this form:

```text
arn:aws:aws-external-anthropic:<REGION>:<AWS_ACCOUNT_ID>:workspace/<WORKSPACE_ID>
```

A JSON array of these ARNs gives the narrowest key scope. Put the array in place of the `aws:SourceArn` value in both service principal statements, and every call is limited to the listed workspaces, `kms:DescribeKey` included. The `StringEquals` entry that lists compartment IDs then becomes optional.